Claude Code keeps plugin marketplaces and the plugin cache in subdirectories of a single root folder, `~/.claude/plugins` by default. Moving that root elsewhere takes one environment variable, and the path supplied should be the parent folder that will hold those subdirectories rather than a cache folder. Although its name mentions only the cache, the variable is `CLAUDE_CODE_PLUGIN_CACHE_DIR`.

```bash
export CLAUDE_CODE_PLUGIN_CACHE_DIR="/data/claude-plugins"
claude
```